# Troubleshooting Claude Code credentials: four cases from May 2026

**Remote Control or `/schedule` is disabled although you are logged in to Claude.ai.**
Check whether `ANTHROPIC_API_KEY`, `apiKeyHelper`, or `ANTHROPIC_AUTH_TOKEN` is set. Claude Code 2.1.139 (May 11, 2026) disabled Remote Control, `/schedule`, claude.ai MCP connectors, and notification preferences when any of the three was set, even if a Claude.ai login also existed. The stated remedy was to unset the API key.

**Cross-account access on Bedrock fails even though `awsCredentialExport` is configured.**
Earlier versions skipped `awsCredentialExport` when ambient AWS credentials resolved. Claude Code 2.1.141 (May 13, 2026) changed this so that it always ran when configured, which fixed authentication for cross-account access. Run `claude --version` to see whether the installed version predates the change.

**A workload identity federation rule covers more than one workspace.**
The minted token has to be scoped to a particular workspace. Version 2.1.141 added the `ANTHROPIC_WORKSPACE_ID` environment variable for that purpose: it scoped the token to a specific workspace when the federation rule covered several.

**A plugin hosted on GitHub has to be cloned on a machine with no GitHub SSH key.**
Version 2.1.141 also introduced `CLAUDE_CODE_PLUGIN_PREFER_HTTPS`. This environment variable made Claude Code clone GitHub plugin sources over HTTPS instead of SSH, and it was meant for environments without a GitHub SSH key.